Claude's web search tool has two cost parts on the Claude API: a fee of $10 USD per 1,000 searches, and standard token rates for the content that searches generate. The second part recurs. Search results are counted as input tokens while Claude keeps searching within the same turn, and they are counted as input tokens again in later turns of the conversation. A budget built on the per-search fee alone leaves these token charges out.